Renée, a network administrator, wants the shell commands Claude Code runs to reach the company's Git server and package mirror and nothing else. She wants to own that list herself.

Bash sandboxing in Claude Code filters traffic with a sandbox network proxy, and two keys in managed settings put the list in her hands:

```json
{
  "sandbox": {
    "enabled": true,
    "network": {
      "allowManagedDomainsOnly": true,
      "allowedDomains": ["git.example.com", "packages.example.com"]
    }
  }
}
```

She replaces the two hosts with her own. The proxy then refuses hosts she hasn't allowed in managed settings, including hosts that Claude names for a command in auto mode.

Renée should keep `allowedDomains` to the hosts developers need, because sandboxed commands can send data to any allowed host. The proxy also filters by hostname, which can leave room for domain fronting.